**Server tools, MCP connector tools and `wait` can't be async**

Server tools, tools of the MCP connector and the wait tool are all outside the async tools feature of the Claude API. An async call is one that the application first answers with a running result (a `tool_result` with `"status": "running"`) and later completes with a late result. Calls to these three kinds of tool never work that way. The wait tool (`wait_20261101`) is on the list even though it exists to support async tools: it lets Claude wait for another call's result, and a call to it can't be async itself.